# Runbook: install and check Claude Desktop's SSH programs on a Linux host

This runbook places the remote server (`server`) and Claude Code (`claude`), which Claude Desktop runs in SSH remote sessions, in a root-owned folder. It assumes that both downloads are verified and that you kept their SHA-256 checksums. `HELPER` is the SSH helper version, and `CODE` is the Claude Code version.

1. Copy both files to a folder on the host that only root can write. As root in that folder, set `HELPER` and `CODE`, then run:

```bash
P=/usr/libexec/claude-desktop-ssh
install -d -m 0755 -o root -g root "$P" "$P/srv" "$P/srv/${HELPER:?}" "$P/ccd-cli"
install -m 0755 -o root -g root server "$P/srv/${HELPER:?}/server"
install -m 0755 -o root -g root claude "$P/ccd-cli/${CODE:?}"
```

2. Add both installed files to the host's application allowlist, if it has one.

3. Let SSH users run `/bin/sh`, plus `stat` and `readlink` from `/usr/bin` or `/bin`. This applies to every host, and `stat` has to accept `-c`, as the GNU coreutils one does.

4. Sign in as one of the SSH users, start `sh`, set both variables again, and run:

```bash
P=/usr/libexec/claude-desktop-ssh
stat -c '%U:%G %a %n' / /usr /usr/libexec "$P" "$P/srv" "$P/srv/${HELPER:?}" "$P/srv/${HELPER:?}/server" "$P/ccd-cli" "$P/ccd-cli/${CODE:?}"
sha256sum "$P/srv/${HELPER:?}/server" "$P/ccd-cli/${CODE:?}"
```

5. Read the output. Each `stat` line has to begin with `root:root` and show `755` or `555`. A stricter mode is acceptable on `/`, `/usr` or `/usr/libexec` if SSH users can still enter the folder. Both checksums have to equal the kept ones. On any mismatch, run neither file, correct the fault, and return to step 4.

6. When everything matches, run both programs in the same terminal:

```bash
"${P:?}/srv/${HELPER:?}/server" --version
"${P:?}/ccd-cli/${CODE:?}" --version
```

The first command prints the version in `HELPER`, and the second prints the version in `CODE`.